**Shortening a conversation that was already summarized**

A Claude API conversation on claude-haiku-5-5 may grow long again after its first summary. You can send the earlier summary and the messages after it in another request, holding back the most recent turns. The result is one new block that stands for the previous summary plus all the messages included behind it, and the turns you withheld follow that block as its kept turns. This is compacting again, part of the compaction beta (`compact-2026-09-04`).